**My judge model writes a sentence or two justifying each score. I was going to nest that text inside `grade`. Good idea?**

Keep it outside. On a `results.jsonl` row in the `/claude-api build-eval` layout, `grade` takes one of three forms: a bool, a number, or a `{metric_id: number}` dict. Rubric text from a judge has its own optional home, an `explanation` field that sits next to `grade` and maps each metric id to a string:

```json
{
  "grade": {"recall": 0.0},
  "explanation": {"recall": "The reply missed the refund request in the ticket."}
}
```

The shape is `explanation: {metric_id: str}`, so the text is keyed by metric id just as the dict form of `grade` is. Because `explanation` is optional, rows without judge commentary can leave it out.